**`organizationInstructions`, `disableDeepLinkRegistration` and `claudeAiImport`**

In Claude Desktop on 3P, the third-party deployment of the desktop app, `organizationInstructions` is the managed-configuration key shown as "Organization instructions". The key `disableDeepLinkRegistration` is shown as "Disable claude:// deep-link handling", and `claudeAiImport` is shown as "Claude.ai data import". Their category is Capabilities. Beyond the standard delivery routes (an MDM profile, the local configuration file or a bootstrap server, unless a key's label states an exception), all three work with the Admin Console.